**`events/poll` and gap reporting**

`events/poll` is the request/response delivery mode of the Model Context Protocol Events extension (SEP-3415, created 2026-10-05). When the server has to start later than the cursor the client supplied, meaning events were skipped, it reports the gap inside the normal result body:

```
{events:[], cursor:<fresh>, truncated:true, hasMore, nextPollMs}
```

The `cursor` field holds the fresh position that the server reset to, and `truncated:true` marks the gap. A gap is never returned as a JSON-RPC error in poll mode.